**Why a plugin eval verdict can change from one run to the next**

When a check in a Claude Code plugin eval passes in one run and fails in another, one possible cause is that a model is making the call. Model verdicts are not guaranteed to repeat, and the longer the text being judged, the more they drift. This behavior belongs to the `llm` grader type of `claude plugin eval`. Two habits keep its scores steady enough to trust: point it only at short outputs, and spell out in the rubric exactly what counts as PASS and what counts as FAIL.